# Streaming replies in the Anthropic Rust SDK

The Anthropic Rust SDK is an async, typed client for the Claude API. It is in beta, and minor releases before version 1.0 can include breaking changes. Besides the ordinary `create()` call, it offers streaming, in which a reply is delivered as a sequence of events while Claude generates it.

The entry point is `client.messages().create_stream(params)`, which hands over events as they arrive. If `accumulate()` is chained before `.await`, the SDK also assembles those events into a complete message, and `final_message()` returns it.

```rust
let mut stream = client.messages().create_stream(params).accumulate().await?;
while let Some(event) = stream.try_next().await? {
    if let Some(text) = event.text_delta() {
        print!("{text}");
    }
}
let message = stream.final_message().await?;
println!("\n{} output tokens", message.usage.output_tokens);
```

Each pass through the loop takes one event from `try_next()`. The `text_delta()` method returns an `Option`, so the `if let Some(text)` branch prints only when an event carries a piece of text. Once the loop ends, the assembled message is available with its usage data, and the last line reports `message.usage.output_tokens`.

Cancellation follows Rust's ownership model. A program that no longer wants the rest of a reply drops the stream. The same rule covers every other request that hasn't finished yet: dropping it cancels it. A chat interface with a stop button, for example, can respond to the click by dropping the stream that it holds.